**`max_tokens` includes thinking that is never returned**

`max_tokens` (`maxTokens` in the Java and PHP SDKs, `MaxTokens` in the C# and Go SDKs) sets a limit that the thinking of Claude Opus 5.6 counts toward. This holds even when the thinking isn't returned in the response. For agentic coding, the recommended value is 128,000 with a streamed response, and a lower limit can cut off a long turn.